**What value goes in `mcp_server_name`?**

*Total beginner here. For `mcp_server_name`, do I paste the server's URL or make up a label?*

Use the `name` you gave the server in the agent's `mcp_servers` array. In Claude Managed Agents (beta), the `mcp_server_name` on an `mcp_toolset` entry must match the `name` of a server listed there. The URL belongs in the server's own `url` field. In these Python arguments for creating an agent, the string `"github"` appears in both places:

```python
mcp_servers=[
    {"type": "url", "name": "github", "url": "https://mcp.example.com/github"},
],
tools=[
    {"type": "mcp_toolset", "mcp_server_name": "github"},
],
```

If you rename the server in `mcp_servers`, change `mcp_server_name` to the same value.